Andrew McNamara, Shopify's Vice-President & Head of Machine Learning, described Sidekick, Shopify's Claude-powered commerce assistant, as "a co-founder" that merchants can lean on. He saw it as particularly valuable for small shops just getting into commerce, which typically have only one employee. In Anthropic's Shopify case study, McNamara also reported that many merchants Shopify had talked to said Sidekick "feels like a lifeline for small businesses."